Transcripts of agent sessions stay stored until you delete them when the agent runs on the Claude Managed Agents beta, since each session is a stateful resource. For questions about Zero Data Retention, abbreviated ZDR, the general answer for this product is that it isn't eligible. The only case where eligibility applies is self-hosted Managed Agents under Legacy ZDR.